**"Sync automatically" for plugin marketplaces in Claude Desktop**

"Sync automatically" was added in Claude Desktop v20.12914.0 (2026-12-31) for plugin marketplaces that users of third-party (3P) deployments add in the Claude tab. It was on by default for new marketplaces. Plugins that the user hadn't changed then updated about daily, and the updates included any new hooks and programs. Either of two settings kept it off: `disableNonessentialTelemetry`, or `disableAutoUpdates`, which also stopped updates of the app.